**Python arguments for an MCP-enabled agent**

`mcp_servers` and `tools` are the two arguments of `client.beta.agents.create` that connect a Claude Managed Agents (beta) agent to a Model Context Protocol server in the Python SDK. The first declares the server. The second lists the built-in `agent_toolset_20260401` and an `mcp_toolset` that names the server. No token is passed here, since authentication comes at session creation.

```python
agent = client.beta.agents.create(
    name="GitHub Assistant",
    model="claude-opus-5-6",
    mcp_servers=[
        {
            "type": "url",
            "name": "github",
            "url": "https://api.githubcopilot.com/mcp/",
        },
    ],
    tools=[
        {"type": "agent_toolset_20260401"},
        {"type": "mcp_toolset", "mcp_server_name": "github"},
    ],
)
```